Tier placement on the Claude API is automatic. It assigns an organization to a usage tier, the level that defines its limits, on the basis of usage history and account standing. An organization that is new, or whose history is limited, may begin in the Evaluation tier, where limits are below the standard ones. With continued use of the API, organizations can move to higher tiers over time.